**Questions a brand lead asks about reviewing work made with Claude**

*Is there a built-in way to check content against our brand?*
Claude's Marketing plugin includes /brand-review, which reviews content against your brand voice, style guide and messaging pillars. The plugin also offers /performance-report for reports covering key metrics, trend analysis, wins and misses, and prioritized recommendations.

*What are those slash commands?*
They are skills, meaning repeatable steps written down for Claude. Adding the Marketing plugin brings in a set of them together, and from then on you run one in any chat by typing / and its name. If your team has its own process, customize the plugin so the skills follow it.

*What should a person check on a design from Claude Design?*
Start by comparing each quote, number and line word for word with the file it came from. Then go through the wording Claude wrote itself and get it approved or replace it. Do this before sharing or exporting, since fixing a graphic after it is posted is hard. Ask for corrections in the chat that produced the design.

*How do I get into a colleague's design?*
The colleague has to share it first, because nobody else can open it until then. They click Share, add you and give you edit access.

*How do I request a change?*
Edit the design directly, or have Claude do it: click Comment, click the part you mean, describe the change, check that Send to Claude is ticked, and post. If no response comes, the comment should be pasted into the chat where the design was made.